Given a project ID and a region such as `global`, a PHP application can build a client for Claude on Google Vertex AI. The Anthropic PHP SDK needs `composer require google/auth` to be run for this. Because the constructor of the Vertex client is private, the two values go to a static method, `Vertex\Client::fromEnvironment`:

```php
use Anthropic\Vertex;

$client = Vertex\Client::fromEnvironment(
    region: 'global',
    projectId: 'my-project-id',
);
```